**Planning question from a project lead: I'm writing the onboarding checklist for Claude Models on Google Cloud (Anthropic managed). What has to exist before the developers write any code?**

First-time setup has three parts. You need a Google Cloud Marketplace subscription, which fits the fact that billing for this platform runs through Marketplace. You need to enable two services. You also need an Anthropic organization, so a Google Cloud account alone doesn't cover it, even though sign-in uses Google credentials.

Add one more line for the developers: the SDK clients, currently in beta, require a workspace ID starting with `wrkspc_` unless a base URL is set. It appears in the Claude Console under Settings > Workspaces, and anyone without Console access has to get it from someone who has access.